**What happens to `reasoning_effort` when the model is Claude**

`reasoning_effort` has no effect on requests that an official OpenAI SDK sends to the Claude API, because the OpenAI SDK compatibility layer ignores it. Most other unsupported fields are likewise ignored without an error. That leniency has exceptions. For example, a `response_format` of `json_object`, or an `input_audio` content part, returns a 400 error.